**Q: Once lead-triage enriches my leads through Apollo or Clay, I figure it saves the industry and headcount into HubSpot so I don't lose them. Is that how it works?**

It doesn't. The lead-triage skill in Anthropic's small-business plugin tells Claude never to write enriched fields back to the CRM from that skill. The enriched values are used for scoring: they go through the same company-fit table as data from an associated company, and those rows are marked "fit from enrichment" in the caveats.

If you want the company records created in HubSpot, the skill tells Claude to offer that afterward as a hygiene run with a different skill, `crm-autopilot`, behind that skill's write gate.